**Does the person I send a Claude artifact link to need a Claude account?**

Usually not. On Team and Enterprise plans, when External sharing is on or an Owner has allowed it for that specific artifact, anyone with the link can open it, and most artifacts shared this way open with no Claude account or sign-in.

There are exceptions:

- Docs and sheets open only for people signed in to Claude, and those people can only view them.
- Legacy artifacts shared from a chat also require a Claude account.
- Some other artifacts show part or all of their content only after the visitor signs in.